One shareable page, `analysis/<name>/REPORT.html`, collects all findings to date on a legacy system labelled `<name>`, and it is refreshed by every command of the Code Modernization plugin for Claude Code. Apart from a build check, whose build output lands in the build's usual location, the plugin's writes are confined to two places: `analysis/<name>/` and `modernized/`. The legacy source files themselves are never edited.